A project manager is drafting a schedule for moving her company's AI agent to a new model provider. Her director asks how long such a switch has taken elsewhere, from the first connection to a full rebuild.

One reference point is Emergent, which builds autonomous coding agents with Claude. In Anthropic's case study, Emergent CEO and co-founder Mukund Jha said, "The API integration was straightforward—we had it running in production within two days." The case study breaks Emergent's technical integration into three parts. Initial setup took two days. Fully optimizing prompts took one week. Restructuring the entire agent architecture around Claude's capabilities took two weeks. The project manager notes that, in Emergent's experience, the first connection was the shortest part and the architecture work was the longest.